**Settings scopes for `claudeMdExcludes` in Claude Code**

`claudeMdExcludes`, the list of CLAUDE.md files Claude Code skips, can be set at any settings scope: user, project, local, or managed. The arrays from different scopes merge, which lets a team define project-level defaults while individuals add local overrides. One file is immune. A managed CLAUDE.md deployed by your organization is not skipped when a pattern matches it, regardless of the scope that sets the pattern.